# Code review: stubs in a Claude Code mod test

The mod under test reads `notes.md` with `$.fs.read`, looks up a value with `$.store.get`, asks the user a question with `$.ui.ask`, and passes other tool calls on. This draft registers stubs, the functions that answer in Claude Code's place under `claude plugin test`:

```typescript
on('fs.read', ($, e) => ({ value: e.path === 'notes.md' ? '# Notes' : '' }))
on('store.get', () => { throw new Error('store down') })
on('tool.call', ($, e) => ({ result: { answers: { [e.questions[0].question]: 'Run it' } } }))
```

**Line 1.** `e.path` arrives as an absolute path, so the equality check misses. Compare with `endsWith`.

**Line 2.** A stub that throws is skipped. To make a call whose stub returns `{ value }` reject inside the mod, return `{ deny: 'the reason' }`. Note that `ui.toast`, `ui.log`, and `ui.status` don't reject. For the success case, look up `e.key`.

**Line 3.** Using `tool.call` is correct, since `$.ui.ask` reaches the stub as a call to the `AskUserQuestion` tool. This mod passes on other tool calls too, so check `e.tool` first and give those a plain `{ result }`.

Revised:

```typescript
const saved = new Map([['count', 7]])
on('fs.read', ($, e) => ({ value: e.path.endsWith('notes.md') ? '# Notes' : '' }))
on('store.get', ($, e) => ({ value: saved.get(e.key) }))
on('tool.call', ($, e) => e.tool === 'AskUserQuestion'
  ? { result: { answers: { [e.questions[0].question]: 'Run it' } } }
  : { result: 'ok' })

await $.tool.call({ tool: 'Bash', command: 'ls' })
```

The last line fires a tool call with the tool's name and arguments as fields. A separate test for the store failure would use `on('store.get', () => ({ deny: 'store down' }))`.